Approval and execution are separate moments for a custom tool call whose permission is `"ask"` in Claude Managed Agents (beta). At approval time, the C# client only remembers the call under its ID and sends the confirmation, using its own `Approve` and `Confirm` helpers and an `approved` dictionary:

```csharp
bool allowed = Approve(call.Name, call.Input);
if (allowed) approved[call.ID] = call;
await Confirm(call.ID, allowed);
```

Execution waits for the server's echo, because a confirmation that is merely queued may be dropped. The go-ahead is a `BetaManagedAgentsUserToolConfirmationEvent` where `echo.ProcessedAt != null` and `echo.Result == "allow"`, and `echo.ToolUseID` finds the stored call.